A developer who needs Claude to honor each detail of a layout is not tied to one notation. Feedback analysis can be requested as JSON with named keys, a sales report as XML with nested tags, and other content through a template of the developer's own making. All three are ways of specifying the output format in the prompt, a Claude consistency technique that relies on defining the format precisely. When a schema fully covers the JSON, structured outputs is the recommended option instead.